A wrong entry in `policy_categories` can be fixed by overwriting the file, as long as Anthropic hasn't already read a valid version. Once it has, that first valid reading is what counts, the investigation is closed, and later uploads are ignored. Since Anthropic reads on a schedule, a valid file can become final at its next check, so review the content before you write it. This limit applies to the response file, your team's report on a Safety Case in Enterprise Frontier Safeguards (beta).